Ibrahim's team reaches Claude through Google Vertex AI and works in Claude Code's VS Code extension. A colleague wrote a mod, an add-on for Claude Code, that draws its own display. Ibrahim wants that display beside his conversation in the editor, but he assumes that his team's provider rules it out and asks the colleague for screenshots instead.

His assumption is out of date. On October 19, 2026, Claude Code 2.1.304 added mod drawing in the VS Code chat panel for sessions on Amazon Bedrock, Google Vertex AI and Microsoft Foundry, for sessions behind an LLM gateway, and for sessions with telemetry turned off. Vertex AI is on that list, so with 2.1.304 or later the mod can draw in Ibrahim's chat panel. A teammate who routes through an LLM gateway or who has telemetry turned off is covered by the same release.